# The `anthropic_beta_telemetry_destinations` data source

The Anthropic Terraform provider manages an Anthropic organization and its Claude Managed Agents resources as code. It is public beta software, and `anthropics/anthropic` is its only official source address. One of its data sources, `anthropic_beta_telemetry_destinations`, lists telemetry destinations, which are registered OTLP/HTTP endpoints to which the API delivers traces. The results arrive in `items`, a read-only list of attributes.

## Arguments

All three arguments are optional. `betas` is a list of values to send in the `anthropic-beta` header, on top of whatever the provider's own `betas` setting holds. `max_items` caps how many items are fetched, and leaving it unset or setting it to 0 fetches all of them. `workspace_ids` narrows the result to destinations that cover at least one given workspace.

```hcl
data "anthropic_beta_telemetry_destinations" "first_ten" {
  max_items = 10
}
```

## What an item holds

Each item has ten read-only attributes: `id`, `display_name`, `created_at`, `updated_at`, `endpoint_url`, `header_names`, `state`, `traces`, `workspaces` and `delivery_health`. The `id` is the destination's unique ID and has the form `tdst_...`. The `display_name` is a human-readable name that is null when none was set.

Two attributes describe where deliveries go and which headers are registered. `endpoint_url` is the base URL of the OTLP/HTTP endpoint, returned exactly as it was registered. When the API delivers, it adds the per-signal path, such as `/v1/traces`, to that base, unless `traces.endpoint_url` is set. `header_names` lists the names of the registered request headers. The values of those headers are write-only, so the data source never returns them.